**When `claude plugin eval` scores are advisory**

`claude plugin eval` (Claude Code v2.1.269 or later) scores a plugin using graders, which are pass/fail checks on what Claude produced. Treat those scores as advisory in two cases: someone else wrote any part of the plugin, or you start the plugin's real MCP servers. The reason is that hooks and servers run outside the agent's sandbox, where they could modify the files the graders read.